**Viewing one Managed Agents session across requests and traces**

A single Claude Managed Agents session spans several requests and can cover more than one trace. To pull it together in an OpenTelemetry backend, group on `anthropic.session.id`. SDK spans and Claude API spans for the session share that value, and your own handler spans show up in the results once you set it on them as well. The value appears on the SDK's `anthropic.sessions.create` span, next to `gen_ai.agent.id`, `gen_ai.agent.name`, `gen_ai.request.model` and `anthropic.session.environment.id`, which identify the agent, model and environment. Tracing is a beta feature on both the SDK and API sides, and these names may change.